**Checking a tool runner's model and message count in TypeScript**

While a beta tool runner from the Anthropic TypeScript SDK is working through a conversation, you may want to log which model it is using or how long the history has become. The runner makes its present parameters available for reading only: `runner.params.model` holds the model name, and `runner.params.messages.length` counts the messages. The property behind both is `BetaToolRunner.params`.

```ts
// runner comes from anthropic.beta.messages.toolRunner({ ... })
for await (const message of runner) {
  console.log(runner.params.model, runner.params.messages.length);
}
```